**I'm new to the Anthropic Terraform provider and a bit confused. Under `sources.model.slack_parent_channel` I see a field called `slack_channel_id`. Isn't that just the ID of the channel I looked up?**

It is not. In the `anthropic_beta_claude_tag_slack_channel` data source, the field name is shared between levels, but its meaning depends on where it sits. Under `sources.model.slack_parent_channel` and `sources.reply_mode.slack_parent_channel`, the read-only string `slack_channel_id` is the parent channel's identifier, starting with `slch_`. Under the `slack_channel` level, a field with the same name and the same prefix holds the channel's own identifier. These levels belong to `sources`, which names the settings level each Claude Tag setting's value comes from.